Two people are weighing the same tool. One is a mechanical engineer with years of crypto history spread over several exchanges, plus DeFi (decentralized finance) activity on a handful of chains. The other is the accountant who has to sort out a client's records before lodging the return. Each wonders whether it was designed for someone in their position.

The listing for the Summ connector on the Claude marketplace speaks to both. Summ produces crypto tax reports, and the connector gives an AI assistant direct access to a Summ account. The listing says it is "built for people with messy portfolios: years of history, multiple exchanges, DeFi activity across several chains," which describes the engineer. It adds that the connector is "equally useful for accountants reconciling a client's data before lodgement," which describes the accountant.